**If a key passes validation when I add it for an EFS customer, that proves it's theirs, yes?**

No. Anthropic doesn't check who owns a key that you register for a customer under Enterprise Frontier Safeguards (EFS) on Claude Platform, so the ownership check falls to you. It matters because whoever owns the key controls the encryption of that customer's data.

Do the check first, before you add the key in the Claude Console or through the Admin API. Look at the AWS account, Google Cloud project or Azure tenant in the values that came back, and confirm that it belongs to the customer. Rely on your own records or on a contact you already trust. Attaching a key is permanent, so this has to happen ahead of the attach.